A quality tester wants to confirm that his company's server hears about it when someone uninstalls their Zoom app. He removes the development version from his own account, watches the server logs, and sees nothing arrive.

The notice he is waiting for is the `app_deauthorized` webhook, a message that Zoom sends to an app's server. According to the zoom-oauth skill of the partner-built Zoom plugin in anthropics/knowledge-work-plugins, Zoom sends it to the app's Deauthorization Notification Endpoint URL when a user removes the app. The skill also states a condition that explains the quiet logs: only public apps receive deauthorization webhooks, and private or dev apps do not. His test with a dev app therefore says nothing about whether the endpoint works. When the app is public, a removal produces a JSON message at that URL whose `event` field is `"app_deauthorized"`.